**Revoking a billing toolset from one team's Slack channel: is one API call enough?**

*Claude Tag, Enterprise org.*

Sometimes it is, and sometimes you need several. In the Claude Tag API (beta, Claude Enterprise organizations only), a Bundle is a named set of access such as connectors, repositories, and credentials, and each place it is attached counts as a separate attachment, called a Bundle target. One detach removes one target. If the billing Bundle is also attached to the channel's workspace, Claude continues to have that access in the channel until the workspace attachment is detached too. Check where the Bundle is attached before you treat the job as finished. Sessions that are already running might also keep the Bundle's plugins and instructions after the detach.